# Briefing: what changes for enrolled participants when a study is amended or stopped

**Subject.** This briefing covers provisions in the clinical-trial-protocol skill, which Anthropic publishes in the anthropics/life-sciences repository, for people already enrolled when a trial changes course.

**If the study continues with new risks.** A protocol amendment that introduces new risks makes re-consent mandatory. The amended informed consent form is submitted to the institutional review board (IRB). Signing the updated version falls to those currently enrolled as well as to anyone who joins later.

**If the study may have to stop.** Section 10.2 names six grounds for early termination:
- The rate or severity of serious adverse events (SAEs) exceeds acceptable risk.
- An interim analysis shows futility, meaning a low probability of achieving the study's objectives.
- New data from other studies render the study obsolete or unethical.
- FDA or another regulator requests termination.
- The sponsor decides to stop for business, financial or strategic reasons.
- Enrollment is inadequate within a reasonable timeframe.

**Care after a stop.** Safety follow-up for enrolled participants goes on, either per protocol or on an abbreviated schedule. Staff track adverse events to resolution or stabilization and encourage each participant to complete a final safety visit.

**Data after a stop.** The team collects everything up to the termination point, completes data entry for what is available, and performs the final database lock. A final study report is submitted to FDA and the IRB. Results appear on ClinicalTrials.gov per 42 CFR Part 11 if that rule applies.